Rosa, a freelance web developer, installed the Claude Desktop app a while ago and has been pasting snippets of a client's site into chat, then copying the answers back into her editor. A colleague told her to use Claude Code, so she went looking for a separate desktop program with that name.

She already has what she needs. In the Claude Desktop app, Claude Code is the **Code** tab. There, Claude reads her project files, makes changes, and runs commands according to the permission mode she picks, so the copying and pasting can stop. The same app also holds chat, which she has been using, and Cowork, which handles longer agentic work. For the client's codebase, Rosa signs in and clicks **Code**.